# Worked example: porting a conversation history to the Claude Go SDK v2

A chat service keeps its history as `anthropic.MessageParam` values and upgrades to the Go SDK version that sends API version `2026-10-21`. The v1 struct had `Role` and `Content` fields. The v2 type is a union with one pointer per role: `OfUser` (`*UserMessageParam`), `OfAssistant` (`*AssistantMessageParam`), and `OfSystem` (`*SystemMessageParam`). `BetaMessageParam` has the same new shape.

Most of the service is untouched. It appends user turns with `NewUserMessage` and Claude's replies with `Message.ToParam`, and both work as they did. So do `NewAssistantMessage`, `NewBetaUserMessage`, and `BetaMessage.ToParam`. The JSON on the wire matches v1, except for the order of keys in a beta system message.

One function restores saved replies with a struct literal. It now wraps the role's type and drops `Role`, which that type marshals itself:

```go
anthropic.MessageParam{OfAssistant: &anthropic.AssistantMessageParam{
	Content: blocks,
}}
```

Another function extracts user content. Its comparison against `anthropic.MessageParamRoleUser` has to go, because the `MessageParamRole` and `BetaMessageParamRole` types were removed along with their constants. It tests the field:

```go
if message.OfUser != nil {
	blocks = message.OfUser.Content
}
```

The service's logger needs the role as text. `message.GetRole()` supplies a pointer to a `string`, which is `nil` if none of the three fields is set, so the logger checks before dereferencing.

The last function copies a message and swaps in shortened content. In v1, assigning `duplicate.Content` left the original alone. In v2 the copy holds the same pointer, and assigning `duplicate.OfUser.Content` rewrites the stored history too. The fix is to build a fresh `UserMessageParam` for the shortened version.